The VistaPrint plugin for Claude, listed in the Claude marketplace under the tagline "Create custom printed products", has 16 tools. In alphabetical order, they are:

- `add_to_cart`
- `configure_product`
- `create_document`
- `edit_document`
- `get_document`
- `get_price`
- `list_projects`
- `product_details`
- `refine_product_selections`
- `remove_asset_background`
- `render_preview`
- `request_product_selection`
- `search_assets`
- `search_products`
- `search_templates`
- `upload_asset`